**Briefing: the Wiley Scholar Gateway plugin**

Wiley Scholar Gateway is a plugin listed in the Claude marketplace on claude.com. Its page sits in the plugins part of the marketplace, at https://claude.com/marketplace/plugins/wiley-scholar-gateway.

The listing describes the plugin in one line: "Scholar Gateway MCP server by Wiley for accessing academic research and publications". That line makes three points.

- **What it is.** The listing identifies the plugin as an MCP server named Scholar Gateway. MCP stands for Model Context Protocol, and an MCP server is a program that makes outside tools or data available to an AI application through that protocol.
- **Who it comes from.** The server is credited to Wiley, whose name also opens the plugin's title.
- **What it is for.** The stated purpose is access to academic research and publications.

Two names therefore appear on the same page. "Wiley Scholar Gateway" is the title of the marketplace entry, while "Scholar Gateway" is the name that the description gives to Wiley's MCP server. Below the description, the page carries an "Add to Claude" link, which opens in a new tab.